An IT administrator at a university wants to replace the help desk's ticketing system. She cannot simply switch it over, because a review board must sign off first, and the board will ask what the switch affects and how to undo it if it fails.

Claude's Operations plugin includes a skill for this paperwork, named `change-request`. It creates a change management request containing an impact analysis and a rollback plan, which answer the board's two questions: what the change touches, and how to reverse it. The skill is meant for proposing a system or process change that needs approval, and for preparing a change record for CAB (change advisory board) review.

She would add the Operations plugin from the Claude plugin marketplace on claude.com and ask for a change request for the ticketing replacement. The skill covers process changes that need approval as well as system changes like hers.